**Q: Desktop looks great now, but I can't find my budget spreadsheet. Do I have to click through every new folder?**

You don't. Claude remembers what it moved during the file-organizing task and where each item went, so continue that conversation in Claude Desktop and ask. An approximate name is a fine thing to offer:

```
Where did that budget spreadsheet end up? I think it was called Q3_budget or something like that.
```

The same approach works for any file you are hunting for in the new folder structure that Claude created.